Suppose a Claude Enterprise organization wants Claude to answer in Slack only where someone has approved it. The obstacle is that public channels are open: every member is able to invite Claude into one. Claude Tag handles this through a default plus exceptions. Claude is switched on individually in the approved channels, using the beta Claude Tag API, and switched off as the default for everything else.